The termination-review skill in Anthropic's employment-legal plugin has Claude check `## Matter workspaces` in the practice-level CLAUDE.md. Workspaces are disabled (`✗`) by default for in-house users, and practice-level context is then used. If they are enabled and no matter is active, Claude asks which matter applies; the user can say `practice-level` or run:

```
/employment-legal:matter-workspace switch <slug>
```

Claude then loads that matter's `matter.md`, writes outputs to the matter folder, and never reads another matter's files unless `Cross-matter context` is `on`.